**`betas` on `anthropic_beta_vault_credential`**

`betas` is the one optional argument of the `anthropic_beta_vault_credential` data source, which reads a vault credential in the Anthropic Terraform provider (public beta). Its type is List of String. The values in it are sent in the `anthropic-beta` header in addition to two other things: `managed-agents-2026-04-01`, which is always sent, and the values in the provider's own `betas`.

```hcl
data "anthropic_beta_vault_credential" "example" {
  credential_id = var.credential_id
  vault_id      = var.vault_id
  betas         = var.betas
}
```